**Who does what when setting up an MCP tunnel for Claude Enterprise on Kubernetes? And do I have to use Helm?**

The setup involves two roles. An engineer deploys the tunnel stack (the tunnel client and the proxy) to the cluster, and someone with the Owner or Primary Owner role handles the steps inside claude.ai, such as creating the tunnel and its tokens.

Helm isn't the only choice. The engineer can deploy the stack with Helm, Argo CD, `kubectl apply`, or Kustomize, and the setup commands are meant to be run in bash or zsh. All four methods target Kubernetes. If you want to run the MCP tunnel on a Linux host, set it up with Docker Compose instead.